# How changes to plugin access are recorded

In a Claude Enterprise organization, access to a plugin can change in several ways, and each leaves a different trace on the Compliance API Activity Feed.

An *installation setting* controls who can use an organization-owned plugin, either for the whole organization or for one group. Setting or removing one emits `plugin_installation_preference_updated`. This event identifies the plugin by its `name` and `marketplace_id` and not by its `id`, so a consumer matches it on that pair.

A *marketplace default* is the installation setting that plugins in a marketplace can inherit. Changing it alters the organization-wide value of every plugin that inherits it, yet the feed gets a single `marketplace_updated` event and no per-plugin events. A report that counts only `plugin_installation_preference_updated` events would miss the change for all of those plugins.

A *share* is access that a member gives to their own plugin. The Plugins API reads shares through `GET /v1/organizations/plugins/{plugin_id}/shares` and cannot change them. Shares given in claude.ai appear on the feed as `role_assignment_granted`, and shares withdrawn there appear as `role_assignment_revoked`. Neither name mentions plugins, so a filter on the word "plugin" drops them.

When an installation setting or a default is changed through the Plugins API, the feed attributes the write to the API key. The actor is an `api_actor` carrying the key's `apikey_` ID, the same actor found in `created_by` on the plugins and versions that the key creates. A write that changes no field or setting records nothing. A nightly job that sends the values already in place therefore adds no events to the feed.